Claude Managed Agents can be used on Amazon Bedrock, where it has an endpoint of its own rather than sharing `bedrock-mantle`, the Messages API endpoint. Its client, its setup, and its permission policy defaults are covered in the Claude Managed Agents for Amazon Bedrock guide. The list of features that `bedrock-mantle` does not support says nothing about Managed Agents, so look up what differs for Managed Agents on Amazon Bedrock separately.